Whose token count matters when a refused Claude prompt is retried on another model with a credit token? The count used is that of the model receiving the retry. There is also a ceiling: if the refused request read 100,000 tokens from its cache, no more than that can be credited. For pricing, the cache is valued at the 5-minute cache write price. These rules determine the amount of a fallback credit, the Claude Platform beta enabled by `fallback-credit-2026-07-01`.